**Is there a template for recurring checks during a long Claude Fable 5 build? What do I need to customize?**

There is, and the interval is the part you supply. Add this instruction to the prompt for the long-running task:

```text
Establish a method for checking your own work at an interval of [X] as you build. Run this every [X interval], verifying your work with subagents against the specification.
```

Replace `[X]` and `[X interval]` with the cadence you want, for example each completed module. The wording has Claude Fable 5 set up the checking method itself, repeat it at that cadence, and measure the work against the specification. Keep the phrase about subagents: separate verifier subagents with fresh context tend to outperform the model critiquing its own output.